`apps-ui-kit`, a skill in the ONLYOFFICE Developer Tools plugin from the Claude marketplace, builds React 19 screens with the ONLYOFFICE UI kit. The kit's package is `@onlyoffice/apps-ui-kit`, and the screens live in the developer's own web app. The skill's coverage includes forms, dialogs, side panels, lists, empty states, toasts, theming and translations.